**Plugins loaded in place from a local-path marketplace**

In Claude Code, a relative-path plugin in a marketplace you added from a local path is "loaded in place": it runs from its folder inside the marketplace directory instead of from a copy in the cache. Such a plugin loads its current source files at every session start. Its version string has no effect on this, so an unchanged `version` doesn't hold you on older files the way it does for a copied plugin.